`/claude-api upgrade` is a command that Claude Code 2.1.239 added for migrating Python projects from version 0.x of the `anthropic` package to version 1.x.

```
/claude-api upgrade
```

The same release updated the Python reference inside the `claude-api` skill so that it covers 1.x. One difference that the updated reference records concerns timeouts: in `anthropic` 1.x they use `anthropic.Timeout`, not `httpx.Timeout`.